**Prompt caching in the Claude Agent SDK**

Prompt caching is applied automatically by the Claude Agent SDK to lower the cost of repeated content. A developer does not need to configure caching for it to take effect. Its activity shows up in the usage object through two fields: `cache_creation_input_tokens` counts tokens used to create new cache entries, and `cache_read_input_tokens` counts tokens read from existing ones. Optional controls such as `ENABLE_PROMPT_CACHING_1H` change how long cache entries last.